# A session that never begins, ends early, looks stuck, or keeps going

Sessions on self-hosted Claude Managed Agents 0.20.0 can misbehave at four points in their life. Each has a distinct cause.

**It never begins.** Since 0.20.0, you can't create a session when an agent and its subagents hold two different skills that share a `name`. Rename one skill or remove it. The release also started telling agents to follow the skills in a Git repository's `.claude/skills` directory, so for sessions with repositories, find out who can commit.

**It ends early.** There are two candidates:

1. A model request overflowed the context window, which ends the session. Release 0.20.0 let each request carry up to 256 KiB more of MCP tool input schemas, which can also cost more. Enable only the MCP tools that the agent needs.
2. The database sits behind PgBouncer in transaction mode, including the PgBouncer built into Azure. Sessions can end permanently in that setup unless you change how your servers connect before the upgrade. During that review, check any connection strings that you wrote, because some forms keep the server from starting at all.

**It looks stuck.** Your client approved, denied or sent a result for a tool call that was already closed, and it is now waiting for `session.status_idle`. That event might never arrive for a repeated answer, so the client shouldn't wait for it.

**It keeps going.** Release 0.20.0 removed the stop at 500 model replies for turns that call sandbox or custom tools. Give each unattended session a session budget. The amount is in cents, so "500" means $5.